Eight entries of the `capabilities` object in the Anthropic Terraform provider's `anthropic_models` data source describe general model features. `batch` reports Batch API support, and `citations` reports citation generation. `image_input` and `pdf_input` tell whether the model accepts image and PDF content blocks. `structured_outputs` covers structured output, JSON mode and strict tool schemas. `effort` gives effort (reasoning_effort) support and the available levels. `thinking` gives the thinking capability with its supported type configurations, and `context_management` gives context management support and the available strategies.